The Model Context Protocol (MCP) Interceptors Working Group reported its work items at different stages in the charter dated 2026-04-21. Marked In Progress were the reference implementation in the Go SDK, the reference implementation in the C# SDK, and the sample interceptors for PII redaction, schema validation, and audit logging. Marked only as Ideating were a common interceptor sidecar runtime and a CLI client for interceptor invocation and testing.